One button on a bike rental company's homepage draws far more clicks than anything else, and the owner is ready to announce that most visitors want to book a tour. His analyst hesitates, since a count of clicks is not a count of people or of bookings. The clarity-click-heatmaps skill deals with this distinction. It is part of Automations.app's Microsoft Clarity Skills plugin in the Claude marketplace.

The listing says that the skill interprets aggregate Clarity click heatmaps and element-level click distributions without confusing clicks with users or conversions. Aggregate heatmaps show clicks in combined form, and element-level distributions show how clicks are spread over individual page elements such as that button. With this skill, the analyst can have the homepage data interpreted as clicks, with users and conversions treated as different measures.